The data system document is mandatory in every Allotrope Simple Model (ASM) output, according to the ASM schema overview of the instrument-data-to-allotrope skill in Anthropic's bio-research plugin. It has seven fields. `ASM file identifier` is the output filename, and `data system instance identifier` is a system ID or "N/A". `file name` gives the input filename and `UNC path` the path to that input file. `ASM converter name` identifies the parser, for example "allotropy_beckman_coulter_biomek", and `ASM converter version` is a version string. `software name` names the instrument software that generated the input file.